The shopping backend interface and the merchant backend interface are at the center of adapting Claude for commerce by hand: you implement the one your agent needs over your own services. Claude for commerce is an open-source reference implementation of both agents on Claude. For this work, its repository has a backend guide that walks through four topics: identity and credentials, ordered flows, checkout hand-off, and products with options.